# Worked Example: An SDK Maintainer Adds Support for the MCP Skills Extension

Priya maintains a Model Context Protocol (MCP) SDK and wants it to support the Skills extension, `io.modelcontextprotocol/skills`. The extension concerns agent skills (structured instructions for agent workflows) and is maintained by the Skills Over MCP Working Group.

**She reads the specification.** Priya starts with the overview on the MCP website. Then she opens the official text, which is published at `specification/beta/skills.mdx` in the `modelcontextprotocol/ext-skills` repository on GitHub.

**She checks for existing work.** The Working Group's charter doesn't hold owners, progress or priorities. Those are kept in the `ext-skills` issues, which track proposals, implementation work and coordination. Priya searches there to see whether someone already owns work for her SDK. Because those issues link out to SDK or client issues where the implementation lives, she opens an issue in her SDK's tracker and links it from `ext-skills`.

**She sets her targets.** Two of the group's success criteria describe what she is aiming for. The implementation criterion calls for SDK and host implementations that pass the applicable conformance scenarios. The interoperability criterion calls for independent MCP servers and clients that discover and load skills consistently.

**She brings a question to the group.** One pattern in her design needs outside opinions. She attends the Working Session, a 60-minute meeting held every Tuesday and open to all participants, which covers technical discussion, pattern evaluation and proposal review.